**Restricting where a browser agent can go**

*I'm a little nervous about letting Claude loose in a browser. Can I limit the sites it opens, or sign off on actions before they happen?*

Both controls exist in the SDK toolsets, which are the beta browser and computer toolsets in the Anthropic Python and TypeScript SDKs. The checks you can configure include a URL policy, which applies to the browser's `navigate` call, and an approval callback.

The SDK runs these checks itself, ahead of your driver, the component that operates the browser or desktop. Only a call that passes the checks you configured is sent on to the driver. A `navigate` call that your URL policy rejects therefore doesn't reach the driver. Note that these are checks you set up, so configure the ones your agent needs.